**Found two old beta strings during a cleanup. Dead code or still doing something?**

*The strings are `files-api-2025-04-14` and `skills-2025-10-02`, sent on our Claude API requests. Nothing is failing, so I can't tell.*

They are unnecessary, but they still have an effect. The first was the beta header for the Files API and the second for the Skills API. Both APIs are out of beta and need no beta header. Requests that keep sending these values succeed, but the responses come back in the old beta shapes.

So check any code that parses those responses when you delete the strings, because it may expect the beta shapes. One Files call does require a different header: filtering `files.list` by `scope_id` for a Managed Agents session needs `managed-agents-2026-04-01`.